**Why did one request eat so much of my usage?**

*I'm on Pro with the unified Claude experience. I asked for a researched spreadsheet and it seemed to cost far more than my normal questions. Is that expected?*

Yes, that's the normal pattern. Unified Claude puts chat and Claude Cowork in the same conversation, so a single request can turn into multi-step work. Longer tasks that search the web, run code, or create files generally consume more of your plan's usage than a quick question does. A researched spreadsheet involves web searching and producing a file, so it falls on the heavier side. Short questions still count toward your limits, but they generally take less. To see where you stand after a large task, open **Settings > Usage**.